Combined automatic and explicit prompt caching in the Claude Messages API uses `cache_control` in two places. The marker on the system text block is an explicit breakpoint that caches the system prompt, and the top-level field lets automatic caching handle the conversation. The automatic breakpoint takes one of the 4 available slots.

```json
{
  "model": "claude-opus-5-6",
  "max_tokens": 1024,
  "cache_control": { "type": "ephemeral" },
  "system": [
    {
      "type": "text",
      "text": "You are a helpful assistant.",
      "cache_control": { "type": "ephemeral" }
    }
  ],
  "messages": [{ "role": "user", "content": "What are the key terms?" }]
}
```